"Circulate and observe" fails as a mid-lesson check under Anthropic's `k12-lesson-differentiation` skill, which asks for a named trigger or artifact during the investigation or sense-making phase of a science lesson. Exit tickets face a similar test: the labels Got it, Almost there and Needs re-teaching are rejected unless each states what a student must produce or demonstrate for the lesson's own Performance Expectation. One example of Needs re-teaching is a student who "cannot state a claim from the data without prompting". The checkpoint and the exit ticket are both mandatory, and together they make up the teacher plan's Formative Check.